**One call the trusted list doesn't unblock**

After you put your Claude Console organization on the **Trusted organizations for sandboxes** list, found on the **Capabilities** page when your plan shows it, one kind of request from a Claude Code cloud session remains blocked even with a listed organization's key. It has to originate somewhere other than the session. The requests in question are scheduled task triggers, which being on the list does not allow.